A technical writer, Ingrid, asked Claude Code to read a vendor's product page and summarize the installation steps. The page was heavy with styling code, and the fetched content ran out before the real paragraphs began. She resorted to pasting the text in by hand.

The tool involved was `WebFetch`, which Claude Code uses to fetch web pages. It works within a content budget, a limit on how much fetched content it takes in, and CSS-heavy pages could exhaust that budget before the actual text was reached.

Claude Code 2.1.105 (April 13, 2026) improved `WebFetch` to strip the contents of `<style>` and `<script>` elements from fetched pages. With those removed, CSS-heavy pages no longer used up the budget early. For Ingrid, the remedy was to update to 2.1.105 or later and give Claude the page address again.